Two tasks remain after a customer matches Anthropic's list, and both are yours rather than the customer's: mark them as eligible, and separate their traffic from ineligible traffic. Until then, the match alone leaves zero data retention (ZDR) off. Marking draws on the notes you keep for every customer checked on Claude Platform, which include the date and the result. The item that marking requires is the ID of the eligibility list version you matched against.